Claude has two ways to pause while a slow tool is unfinished: it can call the `wait` tool, or it can say something and call no tool at all. The second happens, for example, when the user asked a question or when one of several jobs has an outcome worth reporting. On the Claude Messages API with async tools, that response has a `stop_reason` of `end_turn`. An application should treat it as normal and expect the conversation to resume when the running call has a result.